**The APP badge check for Claude Tag**

The **APP** badge tells a Slack user whether the Claude app is installed in the workspace. Claude Tag, which is Claude in Slack, is invoked by mentioning `@Claude`, and typing that mention should show **Claude** with an **APP** badge. When it does not, the Claude app is missing from that Slack workspace. The person to ask is the Slack admin, who needs to install it.